Plugins that arrive from a Git repository leave a thinner trail than uploaded ones on a Claude Enterprise organization's Compliance API Activity Feed. Their arrival is visible only as `claude_plugin_version_created`, because a Git synchronization does not trigger `claude_plugin_created`. Their later removal by a synchronization produces nothing at the plugin level. To recognize the versions stored this way, check the attribution, which is a `system_actor`.